Marcus, an operations coordinator at a catering company, has decided to let Claude summarize his team's Slack chatter, his Notion to-do list and a web page of weekly order figures each morning. He needs to know what to install first.

The feature for this is Cowork, a workspace in Claude that connects to outside tools. Setup has three steps:

1. Download Claude Desktop and start a Cowork session. Going to Claude.ai with remote sessions also works, and the availability of remote sessions depends on the plan.
2. Add connectors, the links between Cowork and his tools, for Slack, Notion and any other tool he wants in the briefing.
3. Install Claude in Chrome and add it as a connector, which gives Claude access to the dashboard.

With those in place, Marcus can request his first briefing.